# Worked Example: Scoring Extractions by Hand in the claude-cookbooks Knowledge Graph Evaluation

This exercise applies the matching rules of the knowledge graph evaluation in Anthropic's claude-cookbooks repository. The gold set is the hand-labeled list of correct answers, and a true positive is an extracted item that matches it. The entities A and B below are placeholders.

**Case 1: an entity with a long name.** Suppose a document's gold entities include "nasa" and the extractor returns "National Aeronautics and Space Administration". Canonicalization lowercases names and maps known surface-form variants through `data/alias_map.json`, which turns this name into "nasa". The result is a true positive, because the canonical name matches a gold entity in the same document. A match found only in another document's gold entities would not satisfy the rule.

**Case 2: three predicates for one pair.** Suppose the gold set has the (source, target) pair (A, B). A predicate is the phrase that labels the link.

| Extracted relation | Endpoints match | Counted |
|---|---|---|
| A "commanded" B | Yes | Yes |
| A "was commander of" B | Yes | Yes |
| A "destroyed" B | Yes | Yes |

The third row is semantically wrong, yet it passes, because a relation counts whenever both canonicalized endpoints match a gold pair and predicate wording is ignored.

**What the relation score means.** Reported relation recall is consequently an upper bound. It shows whether the extractor found the right connections, and it does not show whether they were labeled correctly. According to the evaluation's README, stricter scoring would need an added predicate-similarity check, such as a Claude judge call per candidate pair.